**Q: We've never kept a formal list of champions, and honestly our data is a bit of a patchwork. How would Claude know who to track with the Common Room watchlist skill?**

The skill has Claude propose a champion set from whatever your Common Room workspace already contains. The candidates are:

- contacts tagged "Champion" or something similar, with tags looked up through commonroom_list_objects using objectType Tag
- contacts with a Champion or Economic Buyer persona in Spark, one of the research sources that the plugin draws on
- contacts on closed-won opportunities, provided that Salesforce opportunities are mapped
- power users, identified by product usage
- a segment that the seller names

The closed-won option is available only where that Salesforce mapping exists.